**Q: I pay for Claude Pro and use Claude Code with it. Do the "controller" and "processor" terms I keep seeing for Claude for Work cover me too?**

No, that arrangement is described for Anthropic's commercial products, such as Claude for Work (the Team and Enterprise plans) and the Anthropic API. Claude Free, Pro and Max are consumer products, and Anthropic covers them separately. Claude Code follows the account behind it: when you run it from a Free, Pro or Max account, it falls on the consumer side. So the Claude for Work split, in which the customer organization is the Controller of its Users' data and Anthropic is the Processor acting on the customer's behalf, should not be read as a description of your Pro account.